`to` and `id` are the two arguments of the `import` block that the Anthropic Terraform provider uses to adopt an existing object. `to` is the address the object gets in your configuration, and `id` is the object's import ID:

```hcl
import {
  to = anthropic_workspace.research
  id = "wrkspc_01AbCdEf23GhIj"
}
```

Here the workspace `wrkspc_01AbCdEf23GhIj` becomes `anthropic_workspace.research`. Every resource listed on Anthropic's "How the Terraform provider behaves" page can be imported. For the import ID of any resource, open that resource's reference page for `anthropics/anthropic` on the Terraform Registry.